Having Claude write form-validation code during a task is far less efficient than giving it a finished program to run. With a prepared program, the only tokens spent are those in the result, for example "Validation passed" or a particular error message, and the code itself is never loaded into context. On Claude Platform, developers get this saving by bundling a script such as `validate_form.py` in an Agent Skill, where Claude executes it through bash.